A maintenance engineer at a factory has hundreds of equipment manuals. Some days he needs every mention of a part number, and other days he needs to find the right manual and read it from start to finish.

The LlamaParse plugin for Claude handles collections as well as single files. LlamaParse can index documents and then search across them with what its marketplace listing calls "filesystem-style tools." The listing names four ways to search: locate relevant files, grep for pattern matches, read a file in full, or run hybrid retrieval. Grep means searching text for matches to a pattern.

For the part number, pattern matching is the natural fit. For a full procedure, locating the file and reading it in full suits the task. A LlamaParse account is required.